`deck-refresh` is a component of the Pitch Agent plugin for Claude that updates a presentation with new numbers. Its marketplace listing names four kinds of update: quarterly refreshes, earnings updates, comp rolls and rebased market data. The listing says to use it whenever a user asks for something like "update the deck with Q4 numbers" or "refresh the comps".